**Q: How do I keep staff from opening their own personal Claude accounts with work email addresses? Is that Enterprise-only?**

It works on both Team and Enterprise, and it takes two steps. First, verify your email domain: whoever manages your website domain adds one DNS record, and the verified status can take up to two days to appear. Second, turn on Restrict organization creation. From then on, no one can create a new personal Claude account with a work address. People get into your organization's account instead through an invitation, an invite link, or organization discovery, the prompt to join that staff on your domain see when they sign up. This control is about new personal accounts on your domain.